**`predefined_agents` entries with only an `id` (Anthropic Terraform provider)**

A `predefined_agents` entry names an agent that another agent can delegate to or that a workflow can use. If the entry has an `id` and no `version`, it gets the named agent's latest version when you first apply it, and it stays on that version when the agent gets a new one. The entry takes the latest version again whenever its position in the list changes, for example when you add or remove an entry above it.

```hcl
{ agent = { id = anthropic_beta_agent.researcher.id } }
```